**Why a Claude Tag session still follows old Bundle instructions**

A Claude Tag session that began before its Bundle's instructions were edited goes on using the earlier text, since a running session holds on to the instructions it had at its start. The edited version applies only to sessions begun after the edit. This timing rule belongs to Update Bundle, the beta organization API endpoint that changes a Bundle's name, description or `instructions`:

```
POST /v1/organizations/claude_tag/bundles/{bundle_id}
```